"Use when working with PDF files or when the user mentions PDFs, forms, or document extraction." That sentence tells Claude when the `pdf-processing` Agent Skill, a package of instructions and resources, applies. It follows one that covers the Skill's abilities: "Extract text and tables from PDF files, fill forms, merge documents." Both halves are required, because the decision to trigger a Skill comes from matching the request against this text. The text belongs in the `description` field of the Skill's YAML frontmatter.